**Coming from chat-style APIs: where does the `role: "user"` field go when I talk to a Managed Agents session with curl?**

You don't set a role. In Claude Managed Agents (beta), your message is an event whose `type` is `user.message`. It goes inside an `events` array that you POST to the session's events endpoint, and the text sits in a `content` array of blocks:

```bash
curl -X POST https://api.anthropic.com/v1/sessions/$SESSION_ID/events \
  -H "Content-Type: application/json" \
  -H "x-api-key: $ANTHROPIC_API_KEY" \
  -H "anthropic-version: 2026-10-21" \
  -H "anthropic-beta: managed-agents-2026-04-01" \
  -d '{
    "events": [
      {
        "type": "user.message",
        "content": [{ "type": "text", "text": "Review the auth module for security issues" }]
      }
    ]
  }'
```

`$SESSION_ID` is the `sesn_`-prefixed ID returned when you created the session. Keep the `anthropic-beta` header on the request, since this is a beta API.